A business EIN, or employer identification number, may appear on a 1099, and that is the one designed exception to a rule about tax and identity numbers in Anthropic's small-business plugin. Apart from it, no output may reproduce a Social Security number, an individual tax ID or a national ID number. The rule and its exception are stated in the plugin's personal-data file, found at `small-business/shared/personal-data.md` in the anthropics/knowledge-work-plugins repository.